# Decision guide: Compliance Access Key or Console Admin API key?

The Claude Compliance API takes two key types: the Compliance Access Key (`sk-ant-api01-...`) and the Console Admin API key (`sk-ant-admin01-...`). A poor match between key and endpoint produces a 403. Work through these questions before creating a key.

**Are you reading the Activity Feed?** `GET /v1/compliance/activities` accepts `read:compliance_activities` or `read:org_audit` and otherwise answers with a 403 `permission_error`. Either key type can serve. A Compliance Access Key should be created with `read:compliance_activities`. A Console Admin API key lacks that scope if it was created while the Compliance API was not enabled for the organization.

**Are you reading organization data?** The organizations, roles, groups, effective-settings and Security posture endpoints take `read:compliance_org_data` or `read:org_audit`. Choose a Compliance Access Key with `read:compliance_org_data` selected, because a key from the Admin keys page in the Claude Console cannot carry that scope.

**Are you requesting Safety Cases?** Use a Console Admin API key created while the Safety Cases API is available to your organization. A key that predates availability gets a 403. Flagged message reads are a separate matter, and a 403 there can have other causes and messages.

**Does your organization have a parent?** A Claude Console organization without one is called standalone, and it cannot create a Compliance Access Key. It can still query the Activity Feed with a Console Admin API key created while the Compliance API was enabled.

**Will the key expire?** A Console Admin API key whose expiration date has passed returns 401 with `API key has expired.` and must be replaced by a new key. Compliance Access Keys are created without such a date.